`command-channel-message` fires in the Zoom Video SDK for Web when a command channel message is received. Its payload has five fields. Four are strings: `msgid`, `senderId`, `senderName` and `text`. The fifth, `timestamp`, is a number. The events reference in the partner-built Zoom plugin for Claude gives the full shape:

```typescript
client.on('command-channel-message', (payload: {
  msgid: string;
  senderId: string;
  senderName: string;
  text: string;
  timestamp: number;
}) => {});
```